# Troubleshooting: unexpected results from Cancel a Dream

This entry covers `POST /v1/dreams/{dream_id}/cancel` in the Claude API's Dreams API, which is in research preview. A dream is an asynchronous job that reorganizes a memory store after reading it and past sessions.

**The request returned a 400 error.** Check the dream's state. A dream that is `completed` or `failed` can't be canceled, and trying to cancel one produces a 400. Only `pending` and `running` dreams have work left to stop.

**The response's `status` isn't `canceled`.** The dream may have finished ahead of the cancellation. The response reports `canceled` except when the dream got to `completed` or `failed` first, so handle those two values as possible outcomes.

**A second cancel request changed nothing.** That is the expected behavior. When the dream is already `canceled`, the API hands it back unchanged. A repeated request against a canceled dream therefore differs from a request against a completed or failed one, which gets the 400 error.

**Token counts differ from the ones in the cancel response.** The dream's `usage` can go on changing after the cancel call has returned. Treat the numbers in that response as a snapshot that may not be final.

**It's unclear which ID belongs in the URL.** The path takes `dream_id`, a string holding the ID of the dream itself, which starts with `drm_`. A dream object also carries a `session_id` and `memory_store_id` values, and those are not what this parameter asks for.